**Audience of the Claude Agent SDK workshop**

The Claude Agent SDK workshop (`anthropics/agent-sdk-workshop`, Python) is aimed at technical leaders at the VP or Director level. It assumes they are familiar with LLMs and comfortable in a terminal, while allowing that they may not have written production code recently. Attendees never write code during the session. They read SDK constructs such as `@tool` decorators and `AgentDefinition` objects in the repository's code, but their own work consists of flipping toggles, picking tool categories and writing prompts.